**`execution_identity` is not the sandbox's execution role**

`execution_identity`, a field of a Claude Managed Agents agent on Amazon Bedrock (beta), holds an IAM role in the form `{"type": "aws_role", "role_arn": "<role ARN>"}`. A session of the agent can take this role when its create-session request names none. Despite the word "execution" in the name, the role in this field is not the execution role of the session's sandbox.